The Claude apps gateway was introduced by Anthropic on June 29, 2026, with a description of the setup that came before it. According to Anthropic, running Claude Code on Amazon Bedrock or Google Cloud had previously meant three chores: provisioning a cloud credential per developer, manually pushing settings to every laptop, and standing up separate tooling to see per-developer spend. The gateway is a self-hosted control plane that covers login, policy and cost attribution.